Kwame maintains a server that sits between his company's Claude Code users and Amazon Bedrock. He wrote routes only for paths beginning with `/model/`, and now his logs show `GET` requests on paths he never planned for.

These are expected. Besides the inference calls, an LLM gateway that exposes the Amazon Bedrock format (selected by `ANTHROPIC_BEDROCK_BASE_URL` with `CLAUDE_CODE_USE_BEDROCK=1`) receives these requests from Claude Code:

```
GET /inference-profiles?type=SYSTEM_DEFINED
GET /inference-profiles/{profile}
```

The first arrives on any Bedrock format gateway. The second kind of lookup is conditional: Claude Code sends it when the configured model is an inference profile. Kwame therefore sees `/inference-profiles/{profile}` lookups only from developers whose model setting is an inference profile, and he can label both paths in his logs as normal Claude Code traffic.